Before approving a new CI step, a security reviewer named Amara asks the team a pointed question: if this step runs an AI coding agent, what inside it checks that the files and instructions it receives are safe?

For the Claude Code Base Action (`anthropics/claude-code-base-action`), the answer is that the action itself makes no such check. Its README describes it as a thin wrapper that installs and runs Claude Code with the inputs provided, and says it does **not** enforce any trust boundaries on its own. The README states the responsibility in bold: "The caller is responsible for ensuring the working directory and prompt are trusted."

Amara's review therefore has to cover the workflow that calls the action. She needs to confirm what ends up in the directory where the step runs and where the prompt's text comes from.